Two screens disagree at a company that makes a plant-identification app. The Claude Console says the Amazon S3 bucket failed its last check, while the developer's nightly report, built on the Admin API, calls it `active`.

Both are right, because the report reads only `status.type`. For a customer-owned Amazon S3 bucket with Enterprise Frontier Safeguards (EFS, in beta), `status` carries two more fields when the type is `available`, `active` or `draining`:

- `healthy` says whether the bucket passed its latest check.
- `last_checked_at` gives the time that check ran.

When an `available` or `active` bucket has `healthy` set to `false`, the Claude Console displays **Failed last check**. The report should print both fields beside the type. It shouldn't rely on them alone: `healthy` can remain `true` on a broken bucket if a day's check reaches no result.